**Comparison: Community Signals and Intent Signals in the Common Room Plugin**

The signals guide in the Common Room plugin's account-research skill assigns a meaning to each type of account activity. Two of its categories are community signals, labeled 2nd-party, and intent signals, labeled 3rd-party. The community list covers posts, forum threads, documentation views and events. The intent list covers hiring, funding, news, technology changes and website activity.

**Community signals (2nd-party)**

| Activity | The guide's reading |
|---|---|
| New community post | The author is actively engaged and has a question or idea. |
| Reply or reaction to a post | The person is participating in the community. |
| Forum thread started | Someone is seeking help or sharing feedback and can be engaged directly. |
| Specific documentation page viewed | A specific feature is being researched, which is high value if tied to an expansion area. |
| Event registration or attendance | This is a strong signal of engagement and intent. |

**Intent signals (3rd-party)**

| Activity | The guide's reading |
|---|---|
| Hiring for relevant roles | The team is growing and budget exists. |
| Funding announced | New budget is likely available, so reach out with congratulations. |
| Company news or press mention | The item is a good hook for outreach. |
| Tech stack change | The account may need new integrations. |
| Competitive product removed from stack | A window of opportunity has opened, at very high priority. |
| Website activity spike | The account is in an active research phase. |

The guide's wording varies in certainty. Hiring for relevant roles is taken to mean that budget exists, while funding only makes new budget likely. A tech stack change in general means that integrations may be needed, whereas the removal of a competitor's product is the one intent signal rated "very high priority".